**Will our MCP tunnel's CA renew itself? (Claude Enterprise)**

*We run an MCP tunnel for Claude Enterprise. There's a daily renewal job, so I assumed the certificate authority rolls over automatically when it gets old. Can I ignore its expiry date?*

No. The tunnel stack doesn't renew the certificate authority (CA), and requests through the tunnel fail once the CA expires. You have to replace it yourself, and your deadline depends on where the CA came from. In general, complete the replacement before the CA's expiry date. If you supplied a CA together with its key when you deployed, the deadline is earlier: finish more than 90 days before that date.